**Q: Exact words can't be found in the record. What does brief-section-drafter do?**

The brief-section-drafter skill, in the litigation-legal plugin of Anthropic's claude-for-legal repository, gives Claude two permitted moves. One is to paraphrase without quotation marks, attribute clearly and add a tag:

```
Opposing counsel argued that X [verify against record — Tr. p. __].
```

The other is to mark a placeholder:

```
[verify exact quote — record cite pending]
```

Filling the gap is never allowed, because the skill counts an invented quote, even of one word, as a fabrication. It also requires the reviewer note to flag every `[verify exact quote]` that appears in the output.